**`CLAUDE_CODE_GLOB_TIMEOUT_SECONDS`**

`CLAUDE_CODE_GLOB_TIMEOUT_SECONDS` sets the timeout for searches made with Claude Code's Glob and Grep tools. Although the name mentions only Glob, Grep searches are covered as well. The unit is seconds, not milliseconds. The default depends on the platform: 20 seconds on most platforms and 60 seconds on WSL (Windows Subsystem for Linux). This example allows two minutes:

```bash
export CLAUDE_CODE_GLOB_TIMEOUT_SECONDS=120
claude
```